**Swapping models to trim the storage bill**

The cloud bill for a recipe app shows bucket writes from thousands of ingredient-tagging calls to Claude. Hoping to stop them, the developer switches those calls to a model that doesn't require data retention, within the same workspace.

The swap doesn't take those calls out of Enterprise Frontier Safeguards (EFS), the beta Zero Data Retention offering that writes encrypted Sealed Safety Data to the organization's bucket. On Claude Platform, once EFS has taken effect for a workspace, it applies to every request to every model in it, whatever the model's retention requirement.

The fix is a separate workspace without EFS for the tagging calls, selected by sending its Developer API key or workspace ID. Anthropic doesn't charge for EFS; the cloud provider bills storage as usual, including reads, writes and data egress.